An advisory firm that wants to see how Claude for Financial Advisors works, and how to begin using it, can watch a walkthrough that Anthropic offers on demand. The product connects Claude to a firm's existing tools with workflows for meeting prep, follow-ups, CRM (customer relationship management) updates and compliance checks. The walkthrough is a webinar called "Inside Claude for Financial Advisors."